A reviewer at a company that hosts a plugin catalog raises a worry in a design meeting: what if a submitted plugin contains text written to manipulate the AI that inspects it?

The README for the `scan-plugins` action in anthropics/claude-plugins-community covers this in its isolation note. The reviewing model, `claude-opus-4-8` by default, is given no tools. It sees only the request, which holds the policy prompt and the plugin's files, and it can't read the runner, run anything or use the network. According to the README, text in a plugin can therefore at most change that plugin's own verdict.

That remaining risk is not zero, and the README names three limits on it: the policy prompt, a strict check of the answer's shape, and human review. An answer that isn't exactly a verdict leaves the entry listed as "not assessed".